**I'm new to sales tooling. If I just describe the kind of customer I want, can the Apollo plugin for Claude actually find leads for me, and what do I get back?**

It can, through its ICP-driven prospecting skill. ICP stands for ideal customer profile, and in the Apollo plugin for Claude Code and Cowork you describe yours in plain English. A sample request from the plugin's listing is "Find me 20 CFOs at Series B fintech companies in the US with over 200 employees." Apollo then searches for companies that match, bulk-enriches their firmographic data (details about the companies themselves), and finds the decision-makers. The result is a ranked table of leads, with ICP fit scores showing how well they match the profile you described.